Revenue per visit measures money, so in an Excel data pack for a healthcare or services company it is shown as currency. Counts of locations and visits in the same workbook are shown as plain numbers, while payor mix, same-store growth and other rates are shown as percentages. This split is the formatting guidance for the Healthcare/Services industry in datapack-builder, a skill belonging to the investment-banking plugin in Anthropic's financial-services GitHub repository.